Better synchronization among the AI agents in a safety audit system came from Claude's support for higher API call volumes, by Anthropic's account of one customer deployment on Google Cloud. In the same deployment, precise instruction following by Claude is described as essential to a framework built from multiple agents. Both points appear in Anthropic's case study of the global energy company AES.